Marisol runs infrastructure for a small logistics company. Her team already describes its servers in Terraform, and she wants the secret that a Claude Managed Agents setup uses to be declared the same way. She also wonders whether she could read the secret back later if she lost her own copy.

The Anthropic Terraform provider, installed from the source address `anthropics/anthropic` and currently in public beta, offers the `anthropic_beta_vault_credential` resource for this. It manages a credential stored in a vault. Marisol declares the resource, points `vault_id` at the vault and describes the secret under `auth`.

On her second question, the sensitive fields of a vault credential are never returned in responses. She can send the secret in through the resource, but API responses will not hand it back, so a lost copy cannot be recovered that way.